To change a table in a Supabase project from Claude Code, a user can write "Create a new migration to add an email column to the users table". Other natural-language requests follow the same pattern: "Show me the logs for my Edge Functions", "Generate TypeScript types for my database schema", "Run a SQL query to get all users created this month", and "List all my Supabase projects". Connecting a Supabase account comes before such prompts. They are the examples given in the listing of the official Supabase plugin for Claude Code.